Why is `claude-tools` unusable for an Agent Skill when `writing-documentation` is fine? Each consists only of lowercase letters and a hyphen, so each passes the character rule, which also permits numbers. The difference is that `claude` is a reserved word, as is `anthropic`, which excludes `anthropic-helper` too. Names like `managing-databases` and `testing-code` satisfy both conditions and are valid values for the `name` field in the YAML frontmatter of `SKILL.md`.